A controller receives a revenue figure that looks higher than she expected. Before she repeats it to the board, she wants to see where it came from and which records were counted.

Coefficient SuperAgent, a Claude marketplace data agent that answers questions about company business data, is built to allow that check. For every answer, it shows which source data it queried and which filters and calculations it applied. The controller can also open the rows behind the answer in a data table that is sortable and searchable. She can sort the rows, search for a particular account and check the numbers herself.